An account executive has prospects asking, live on calls, what they would get back for their money, and her company's attempts at a tool to answer them keep stalling. OpusClip had the same trouble, according to Anthropic's case study: weeks of internal attempts to build an ROI (return on investment) calculator had failed. Franz-Josef Schrepf, Head of Enterprise Revenue and Partnerships, then fed transcripts from internal meetings to Claude Code and asked it to design the calculator. Within 60 minutes it produced a spreadsheet calculator for live sales calls, detailed enough to build a business case but simple enough for customers to experiment with. OpusClip's sales team uses it daily, and it unblocked five enterprise deals in the first month.